The `read:org_audit` scope on a Compliance Access Key opens both routes to Security posture data in the Compliance API: the Activity Feed, which records attestation changes, and the results endpoint, which returns current control results. Two other scopes each open one route. `read:compliance_activities` lets a key read Security posture activities from the Activity Feed, and `read:compliance_org_data` lets a key call the results endpoint. Security posture is the claude.ai page that compares an organization's settings with Anthropic's recommended controls.